**Q: The session is created, but where does my prompt go? Also, can I ask a follow-up later, or do I need a new session?**

In Claude Managed Agents, you give a session its task by sending it a `user.message` event. With the Python SDK's beta namespace, where `client` is `Anthropic()` and `session` came from `client.beta.sessions.create`:

```python
client.beta.sessions.events.send(
    session_id=session.id,
    events=[
        {
            "type": "user.message",
            "content": [{"type": "text", "text": "Make the failing tests pass."}],
        }
    ],
)
```

A follow-up doesn't need a new session. After a turn ends, send another `user.message` to the same `session.id`, for instance to ask the agent to re-run the tests. If you watch progress over the event stream, open the stream before sending so that early events aren't lost.